Six weeks before a Model Context Protocol (MCP) specification release, a Working Group lead has two questions: one about a problem in the release about to ship, and one about priorities for the release after it. He is unsure who owns each.

SEP-3398, the MCP process proposal on release cycles accepted 2026-10-14, has a primary and a secondary release manager coordinate each cycle, and successive cycles overlap by two months. In that overlap, the current secondary doubles as primary for the following cycle. That person helps stabilize the current release and also leads next-cycle planning together with the incoming secondary. The outgoing primary stays accountable for the current release until it is published. So the current primary answers for his first question, and the current secondary, acting as next cycle's primary, leads the planning behind his second.